**Triage Log: Four Tickets Tagged "anthropic upgrade"**

All four tickets concern the `anthropic` Python SDK.

**Ticket A: "Bump the reporting service to 1.x."** The service's declared requirement turned out to be on 1.x already. No version bump is needed. The ticket was retitled as a call-site cleanup, meaning a pass over the code that uses the SDK, with the dependency left untouched.

**Ticket B: "Add a requirements file so the ops scripts can be upgraded."** The scripts sit in a bare directory, and nothing there declares `anthropic`. Creating a manifest is not part of a 0.x to 1.x upgrade. The code gets upgraded and the install command goes in the hand-off notes. The same handling applies where `anthropic` arrives only as a transitive dependency, pulled in by another package.

**Ticket C: "While we're here, go to 2.x."** Split off. SDK 2.x sends API version `2026-10-21`, and SDK 1.x sends `2023-06-01`, which is why a move to 2.x is run as an API version migration and kept apart from the SDK upgrade. The owning team chose to remain on 1.x, so their work follows the 0.x to 1.x upgrade path.

**Ticket D: "Our upgrade guide and the SDK repo describe one change differently."** Resolved in favor of the repository. `MIGRATION.md` in the `anthropic` Python SDK repository is the authoritative record of what changed from 0.x to 1.x, so the edit follows it. The discrepancy was recorded in the upgrade report so that reviewers know why the code departs from the guide.